**Getting 403 on the Compliance API `user_preferences` call. Key has `read:compliance_org_data`. What's missing?**

The key lacks `read:compliance_user_data`. Although the path sits under an organization, `GET /v1/compliance/organizations/{org_uuid}/user_preferences` requires the user-data scope and does not use `read:compliance_org_data`. Any call made with a key that doesn't carry `read:compliance_user_data` returns 403 Forbidden.

Create a Compliance Access Key (the `sk-ant-api01-...` key type that the Compliance API accepts) with `read:compliance_user_data` and retry. This endpoint, which returns the instructions members saved for Claude in claude.ai and Cowork, is in beta and works only for Claude Enterprise organizations.